**Paying twice and finishing no sooner**

Picture a Claude API workload whose slowest tasks are simply the biggest ones, such as long reports. Starting a backup attempt at a deadline would bill each late task for another run that is just as lengthy. If the slow tasks instead stall or vary from sample to sample, the backup has a real chance of finishing first. This is how to judge a hedged request: find the cause of slowness, then count what fraction of tasks reach the deadline, because added cost follows that fraction. Cancelling the slower attempt reduces the charge. The operation must tolerate running twice.